A crossword-clue generator built on the Claude API is scored in two ways: pass or fail on the whole puzzle, and partial credit for individual clues. After dropping a reasoning block from the prompt, the developer sees the same pass count and is about to record "no difference."

The record should name the metric, because a tie is relative to what was measured. In a measured ablation of a forced-reasoning ritual, a cleaned opener was run with and without the block. The two variants tied exactly on the held quality gate, the bar used for the decision, and came within 2% on cost. The partial-credit diagnostic still moved.

An accurate note for the generator would say that the variants tied on whole-puzzle pass rate and would list the partial-credit scores for both. The conclusion that the block is unneeded holds only at the scale the test could detect.